# Timeline of an Earnings Update in the earnings-analysis Skill

The earnings-analysis skill belongs to the earnings-reviewer agent plugin in Anthropic's financial-services GitHub repository. It produces equity research earnings updates, which are reports on quarterly results for companies already under coverage. The skill gives an update a turnaround of 1-2 days and a focus on what's new. An initiation report, the complete-company study that comes first when a company is not yet covered, takes 3-6 weeks and focuses on everything. The update workflow has five phases, each with a time budget.

**Phase 1, Data Collection (30-60 minutes).** The latest earnings materials are found by web search and their dates are verified.

**Phase 2, Analysis (2-3 hours).** Each key metric gets a beat/miss analysis, meaning a check of whether results beat or missed estimates. Results are broken down by segment, geography and product, margins and guidance are analyzed, and the financial model and estimates are updated.

**Phase 3, Chart Generation (1-2 hours).** The skill calls for 8-12 charts on quarterly trends and what's new. They show quarterly revenue progression, quarterly EPS (earnings per share) progression, quarterly margin trends, revenue by segment or geography, key operating metrics, a beat/miss summary, estimate revisions and valuation.

**Phase 4, Report Creation (2-3 hours).** The report is written as an 8-12 page DOCX file that follows a specific structure.

**Phase 5, Quality Check & Delivery (30 minutes).** Content, formatting, accuracy and timeliness are verified before the report is delivered.